**What an admin can set in the Enterprise Admin Console**

Before a planning meeting, Hana, an operations lead at a game studio, writes down what she needs to control in the Claude Desktop app that her teams run on a third-party cloud: how model requests are served, which tools and add-ons the app connects to, who uses it, and what each kind of user may do. She asks whether one place covers the list.

Anthropic's Enterprise Admin Console, an optional web console announced in beta on September 8, 2026, covers five areas for Claude Desktop on third-party clouds:

- the inference method
- MCP servers
- plugins
- users
- role-based access

Hana would set these in the console, which admins reach by signing in at claude.ai/admin-settings after asking their Anthropic representative. Anthropic must first set up an organization for the studio's deployment.